**Two meanings of "take this channel out of Terraform" for Claude Tag: which is which?**

My lead asked me to drop our #incidents channel from the Claude Tag config. Are there different ways to do that?

**Answer:** There are two, with very different results, so ask which one your lead means. Anthropic's Terraform provider manages Claude's Slack settings through the Claude Tag API (beta, Claude Enterprise organizations only).

* A `removed` block with `destroy = false` ends Terraform's management. The channel stays in Claude Tag.
* Destroying the `anthropic_beta_claude_tag_slack_channel` resource removes the channel from Claude Tag. Its settings, sessions, memory, and other Claude Tag data are deleted, and you can't undo that.

Pick the `removed` block if the channel should live on outside Terraform. Destroy the resource only when the channel's data should go too.